"Default state" is a setting on an MCP server in the Enterprise Admin Console, and the Claude for Microsoft 365 add-in for Excel, PowerPoint, Word, and Outlook doesn't use it. A server whose "Default state" is "Off" works in the add-in like any other server. Members who don't want it can switch it off themselves in the add-in's "Connectors" menu. An admin who needs to keep the server away from members has to withhold it, by removing it in the console or leaving it out of a group's server list.